A routine in Claude Tag is standing work that a user sets up in a direct message (DM) with Claude. The user tells Claude once when to post and what to include. A meeting-prep routine, for example, has Claude post prep notes every morning for that day's meetings. The posts continue until the user changes the routine or stops it.